A product manager at a games studio, Luis, has a sign-up form that asks for a birth date and a country. The app is meant to behave differently for children, teenagers and adults, and he wants to see each path run with a believable account.

The Proxy Mail QA plugin in the Claude marketplace includes a skill for this, `age-and-region-testing`. It tests an app's age gate, parental consent, 18+ or 21+ content and country rules. It does so with Proxy Mail QA test accounts, each of which has an exact age or a country. The ages include users under 13 and teenagers. Luis could use an under-13 account against the parental consent step, a teenage account against the 18+ content, and accounts with different countries against the country rules.